Directory backup routing rules in Zoom Phone can be added, listed, read, updated and deleted through the API. A new rule is sent by POST to `/phone/routing_rules` (`addRoutingRule`), and a GET on that path lists the rules (`listRoutingRule`). Once a rule's ID is known, `/phone/routing_rules/{routingRuleId}` accepts GET (`getRoutingRule`), PATCH (`updateRoutingRule`) and DELETE (`deleteRoutingRule`). These five operations form the Routing Rules tag in the Phone endpoint inventory of the partner-built Zoom plugin in anthropics/knowledge-work-plugins.